Read the wording of a Claude Code `Request too large` error before choosing a fix. If the phrase `compacting cannot make it fit` is absent, the goal is to shed the images and attachments that have built up over the conversation and pushed the request toward the API's 32MB limit. The command that removes them is `/compact`.